Processing raw video or share frames in a Zoom Video SDK application on Linux involves two notifications: one for frames and one for video switching on or off. YUV420 frames come in through `onRawDataFrameReceived`, while on/off changes come in through `onRawDataStatusChanged`. The Linux architecture guide in the Zoom plugin for Claude has the developer override both in a class that implements `IZoomVideoSDKRawDataPipeDelegate`.

```cpp
virtual void onRawDataFrameReceived(YUVRawDataI420* data) override {
    // Process YUV420 frame
}
virtual void onRawDataStatusChanged(RawDataStatus status) override {
    // Video on/off
}
```